A conversation on Claude Opus 5.6 can hit the "bound to a different conversation" 400 error through a change on an MCP server. If the app uses the MCP connector and the server's tools change mid-conversation, the prefix check, which looks for altered content ahead of resent thinking blocks, can fail. The safeguard against this is a beta feature: a pinned MCP tool list.